After answering a long run of setup questions, a solo in-house attorney has only a few minutes to look over the result and wonders which part deserves her attention most.

The cold-start-interview skill in the privacy-legal plugin, from Anthropic's claude-for-legal repository, has an answer built in. After writing the practice profile, the file that every other skill in the plugin reads, Claude is told to show a summary and direct her to one part:

> "Here's what I heard. The DPA playbook is the part to check hardest — did I get your positions right?"

The DPA playbook records what the team will and won't agree to in a data processing agreement, including its standard terms, its fallbacks and the terms it never accepts. The summary step asks her to confirm that the interview captured those positions correctly.